**Q: We manage MCP servers from our own host code. Is it possible to activate an MCP channel programmatically through the TypeScript Agent SDK, and where would I look to see a server's capabilities?**

Both pieces came in version 0.2.84 of the Claude Agent SDK for TypeScript, which added them for SDK-driven MCP (Model Context Protocol) channel activation. The method is `enableChannel()`, and it is what your host code calls to activate a channel. The companion addition is a `capabilities` field on `McpServerStatus`, the type that describes an MCP server's status. So read `capabilities` from the server's `McpServerStatus` and use `enableChannel()` for the activation. If either name is missing from your types, your installed SDK may predate 0.2.84.